**Q: I came across `/pr-review-toolkit:review-pr` in the anthropics/claude-plugins-official repo. What does it actually do?**

It runs a comprehensive pull request review by handing the work to multiple specialized agents, each of which concentrates on a different aspect of code quality. The command is defined in `plugins/pr-review-toolkit/commands/review-pr.md` in that GitHub repository and belongs to the PR Review Toolkit plugin. That plugin bundles 6 review agents: comment-analyzer, pr-test-analyzer, silent-failure-hunter, type-design-analyzer, code-reviewer and code-simplifier. A full review with default settings needs no arguments:

```
/pr-review-toolkit:review-pr
```